**Q: What's the command skill-creator uses to tune a skill's description, and do I have to sit and wait for it?**

The skill-creator skill in Anthropic's claude-plugins-official repository has Claude save the eval set, the JSON file of test prompts, to the workspace and then run the optimization loop in the background:

```bash
python -m scripts.run_loop \
  --eval-set <path-to-trigger-eval.json> \
  --skill-path <path-to-skill> \
  --model <model-id-powering-this-session> \
  --max-iterations 5 \
  --verbose
```

The skill tells Claude to let you know that the run will take some time. While it runs, Claude is instructed to tail the output periodically and update you on which iteration the loop has reached and what the scores look like.